**How to Set Up the Semgrep Plugin in Claude Code**

This guide covers the Semgrep plugin from the claude.com plugin marketplace. The plugin works with Claude Code, where it spots security vulnerabilities in real time while Claude is writing code and steers Claude toward secure code from the outset.

**Step 1: Install the plugin.** Installation comes first, and the setup command is run afterward.

**Step 2: Run the setup command.** Enter the following:

```
/semgrep-plugin:setup_semgrep_plugin
```

This single command handles two jobs: it configures Semgrep, and it authenticates your account.

**Step 3: Work as usual.** Once setup is complete, the plugin operates automatically, and day-to-day use calls for no additional commands. Security scans run in the background on every code change, and secure coding guidance reaches Claude with each prompt.

**What triggers the scans.** You do not start scans by hand because the plugin uses a post-tool hook, an automatic step that fires after every file write or edit. Each time it fires, the hook runs a Semgrep scan on the changed code so that vulnerabilities are caught before they make it into your codebase. The plugin's listing describes the result as "a continuous security feedback loop without any manual intervention."